**I'm replaying a log of everything my client sent in an old Claude Managed Agents run, including tool results and an interrupt, into a fresh session at creation. Why won't it take them?**

Those events need an agent turn, and a brand-new session doesn't have one. In Claude Managed Agents (beta), `initial_events` is the list of events sent at creation time, before the agent has done anything. Three event types respond to an agent turn and are therefore refused:

- `user.tool_confirmation`
- `user.tool_result`
- `user.custom_tool_result`

`user.interrupt` is refused for a related reason: there is no turn for it to stop. Filter your log down to `user.message` events and at most one `user.define_outcome`, the only types the field accepts, and stay within the 50-event maximum. Leaving in even one event that fails validation rejects the entire request.